From $20 per seat per month, billed annually and before applicable tax, an organization gets Claude Code with Code Review, scheduled tasks (beta) and contribution metrics (beta) on Anthropic's Team plan. Up to $500 a month in pooled API credits and mixed seat types come with it, as do SSO, central billing and admin controls. Claude Cowork, Artifacts, Claude Tag, Microsoft 365 and enterprise search are included too. Seats are managed self-serve, and extra usage is charged at standard API rates. Anthropic may change prices and plans, and usage limits apply.